**Frequently asked questions about the Claude Academy course "AI Fluency for small businesses"**

**How much time does it take?**
Plan on about 3.5 hours.

**Is there an assessment or a credential?**
The course includes 1 quiz, and a completion badge can be earned at the end.

**Do I have to use Claude.ai?**
No. Claude.ai appears in the course examples, but any chatbot will work. Having some AI chat tool available is recommended so that you can do the hands-on practice.

**Does it teach AI Fluency fundamentals in depth?**
It covers them lightly. Participants looking for deeper understanding should complete "AI Fluency: Framework & Foundations" before starting this small business-focused course.

**Who made it?**
Four organizations partnered on it: Anthropic, PayPal, Prospect Butcher Company, and MAKS TIPM Rebuilders. Anthropic is a frontier AI safety company and the maker of Claude. PayPal is a platform that helps businesses of all sizes make selling and shopping simple and secure.

**Which businesses appear in the lessons?**
Two small businesses are featured throughout. Prospect Butcher Company is a butcher shop in Brooklyn, and MAKS TIPM Rebuilders rebuilds automotive power modules. Each uses AI to grow.

**What license covers the material?**
It is released under the CC BY-NC-SA 4.0 license, and the copyright is held by Anthropic, dated 2026.